**Q: My understanding is that Anthropic's Prompt Engineering Interactive Tutorial aims to teach you to fix prompts that fail, and not only to write new ones. Is that right?**

Yes. The README lists four things learners should be able to do after completing the course, and one is to recognize common failure modes and learn the "80/20" techniques to address them. The other three are to master the basic structure of a good prompt, to understand Claude's strengths and weaknesses, and to build strong prompts from scratch for common use cases. These goals were set for models that have since been retired, and the tutorial, in the GitHub repository anthropics/prompt-eng-interactive-tutorial, is no longer maintained.